**Who sent the status code in a refused artifact fetch?**

A status such as 403, 407 or 502 in Claude Code's "proxy refused the connection" message was sent by the proxy, not by the server holding the artifact. Before any artifact content can travel through a proxy, Claude Code has to ask for a tunnel, and a refusal ends the attempt with nothing delivered to the destination. The request being refused is `CONNECT`, and the destination it names is the artifact content host, `*.frame.claudeusercontent.com`.